**`client_assertion` and the other form fields for the AKS Entra request**

`client_assertion` is the form field that carries the contents of the file at `AZURE_FEDERATED_TOKEN_FILE` when an Azure Kubernetes Service (AKS) pod fetches a Microsoft Entra token for the Claude API by hand. It is posted with four other fields to the tenant's v2.0 token endpoint, and the JSON response holds `access_token`. In Python:

```python
import os
from pathlib import Path

import requests

response = requests.post(
    f"https://login.microsoftonline.com/{os.environ['AZURE_TENANT_ID']}/oauth2/v2.0/token",
    data={
        "client_id": os.environ["AZURE_CLIENT_ID"],
        "grant_type": "client_credentials",
        "scope": "api://<APP_ID>/.default",
        "client_assertion_type": "urn:ietf:params:oauth:client-assertion-type:jwt-bearer",
        "client_assertion": Path(os.environ["AZURE_FEDERATED_TOKEN_FILE"]).read_text(),
    },
    timeout=5,
)
response.raise_for_status()
entra_token = response.json()["access_token"]
```